**Q: A card of suggested skills appeared during my session. What produced it, and why don't I get it everywhere?**

That card comes from the built-in Claude Code tool `propose_skills`. It shows a card of proposed skills for you to review and save to your claude.ai account, so the card is your chance to look the proposals over before saving them. A skill is a reusable prompt-based workflow that extends Claude. You don't see the card everywhere because the tool's availability is limited: it is available in some Projects and cloud Cowork sessions. Note the spelling if you refer to the tool by name, since `propose_skills` is lowercase with an underscore, unlike names such as `ListSkills`.